**Anthropic handles multitenant isolation for Claude Managed Agents, so sessions on my self-hosted machine can't see each other's memory files even on a common disk, right?**

No, that is a mistaken assumption. Anthropic secures multitenant isolation in the parts it runs, and your filesystem is not one of them. With self-hosted sandboxes (beta), the worker stores working copies of attached memory stores under `/mnt/memory/` while it serves a session. If several sessions share a filesystem, keeping them isolated from one another is your responsibility.

The permissions on the `/mnt/memory/` path are also yours to set. So is cleaning up any copy left behind by a worker that exited without running its teardown.